A button click, a menu selection or a slash command can each start a predefined workflow in an app connected to a Model Context Protocol (MCP) server. The timing belongs to the person using the interface, who decides when the workflow runs. MCP calls this primitive a prompt, and it is the one of the three core primitives that the user controls.